**What's the difference between `stream.each` and `stream.text.each` when streaming from Claude in Ruby?**

They iterate over different things. In the Anthropic Ruby SDK, `anthropic.messages.stream` opens a streaming response over Server-Sent Events (SSE), taking `max_tokens`, `messages` and `model`. Calling `stream.each` gives you the streamed items, each carrying a `type`. Calling `stream.text.each` gives you the text alone.

```ruby
anthropic = Anthropic::Client.new
stream = anthropic.messages.stream(
  max_tokens: 1024,
  messages: [{role: :user, content: "Write a haiku about rain"}],
  model: Anthropic::Model::CLAUDE_OPUS_5_6
)

stream.text.each { |text| print(text) }
```

To inspect item types, replace the last line with `stream.each { |message| puts(message.type) }`. The `stream` method also exposes other helpers, including accumulation and SDK-specific events.